# Decision Guide: Four Deployment Paths for an MCP Server

The `build-mcp-server` agent skill, part of the `mcp-server-dev` plugin, asks about a use case and then recommends one of four deployment paths for a Model Context Protocol (MCP) server. It scaffolds the project to match that recommendation.

| Situation | Path | Skill that takes over |
| - | - | - |
| The server wraps a cloud API | Remote Streamable HTTP | None |
| Users need interactive widgets in chat | MCP apps | `build-mcp-app` |
| The server must touch the user's machine | MCP Bundles (MCPB) | `build-mcpb` |
| The server is a prototype | Local stdio | None |

**Does it wrap a cloud API?** Remote Streamable HTTP is the default. Users face zero install friction, a single deployment serves all of them, and OAuth flows work properly because the server can handle redirects and token storage.

**Is a flat form too limited?** Elicitation, MCP's way of gathering structured input from the user, has flat-form constraints. When those constraints don't fit, an MCP app extends the server with interactive UI widgets rendered inline in chat, such as forms, searchable pickers, charts and live dashboards.

**Does it read local files, drive desktop apps or talk to localhost services?** Choose MCPB. It packs a local stdio server and its runtime into one `.mcpb` archive, which users can install without setting up Node or Python.

**Are you still experimenting?** Local stdio is available for prototyping, and MCPB is the upgrade path once the server is ready to distribute.